Every Friday afternoon, Mateo blocks out two hours to skim the week's commits for anything that looks unsafe. His team at an online furniture retailer commits many times a day, so he always falls behind, and a risky change from Monday can sit unnoticed until the end of the week.

Continuous Scanning in Claude Security addresses that delay. When new commits land, Claude Security runs an efficient scan and surfaces any new findings, meaning newly detected security issues, so they can be remediated quickly. The trigger is the arrival of new commits, so the check follows the pace of the team's work instead of Mateo's calendar. Claude Security is a capability built into Claude and is available in beta for users on Enterprise plans.